# Code review: a launcher for `CLAUDE_CODE_PROCESS_WRAPPER`

A teammate submitted a launcher script and the Claude Code setting that points to it. `CLAUDE_CODE_PROCESS_WRAPPER` is the environment variable that names a launcher, a program through which Claude Code starts its processes.

```sh
#!/bin/sh
echo "starting Claude Code"
"$@" &
```

```json
{
  "env": {
    "CLAUDE_CODE_PROCESS_WRAPPER": "launcher"
  }
}
```

**Comment 1: the last line.** This script puts the command in the background and exits. A launcher has to replace itself with Claude Code, so it must end by calling `exec "$@"`. One that starts and then exits without doing so fails the session it was starting. The session's row in agent view reports that the launcher `must exec, not daemonize`, followed by anything the launcher printed.

**Comment 2: the value.** The variable needs the absolute path of an executable. Claude Code does not run unwrapped when the value is unusable; it refuses to start the affected process. Configuration errors begin with the variable name and give the reason, as in ``CLAUDE_CODE_PROCESS_WRAPPER: launcher `/opt/corp/launcher` is not an executable regular file``.

The corrected pair:

```sh
#!/bin/sh
exec "$@"
```

```json
{
  "env": {
    "CLAUDE_CODE_PROCESS_WRAPPER": "/opt/corp/launcher"
  }
}
```

**Comment 3: restart the service.** The background service is the process that hosts background sessions. After correcting the `env` block, run `claude daemon stop --any` so that the next dispatch starts a wrapped service.

**Comment 4: verify.** Open `/status` and read the Self-exec entry. It shows the resolved launch command and warns when the running background service doesn't match it. From a shell, `claude daemon status` is the alternative check.